**Adding and listing federation issuers in TypeScript**

To see an organization's federation issuers or to add one, a program uses the single path `/v1/organizations/federation_issuers`, and the HTTP verb decides the action. A GET yields a `BetaFederationIssuersPageCursor`, while a POST creates an issuer and yields a `BetaFederationIssuer`. The Anthropic TypeScript SDK exposes these as beta methods: the GET is `list` and the POST is `create`, both on `client.beta.organization.federation.issuers`.

```ts
// client: SDK client; params: request parameters
client.beta.organization.federation.issuers.list({ ...params });   // GET
client.beta.organization.federation.issuers.create({ ...params }); // POST
```